**Download File on Claude Platform on AWS**

Download File on Claude Platform on AWS uses the host `aws-external-anthropic.$AWS_REGION.api.aws` and returns the content of the file named by `$FILE_ID`. The curl request is signed with AWS SigV4 through `--aws-sigv4`, passes the access key pair with `--user`, sends the session token in `x-amz-security-token`, and identifies the workspace in `anthropic-workspace-id`. Only tool-generated files can be downloaded.

```bash
curl https://aws-external-anthropic.$AWS_REGION.api.aws/v1/files/$FILE_ID/content \
    -H 'anthropic-version: 2026-10-21' \
    --aws-sigv4 "aws:amz:$AWS_REGION:aws-external-anthropic" \
    --user "$AWS_ACCESS_KEY_ID:$AWS_SECRET_ACCESS_KEY" \
    -H "x-amz-security-token: $AWS_SESSION_TOKEN" \
    -H "anthropic-workspace-id: $ANTHROPIC_AWS_WORKSPACE_ID"
```